"Newer format means twelve keys," reads an assertion in a school-bus routing company's checker for Anthropic access records. It fires on valid records that have only eleven.

In the Access Transparency transparency log (in beta on Claude Platform, read with the Compliance API), each event becomes a leaf, and a leaf version is a fixed set of fields. Versions `0x01` and `0x02` share the same 11 required fields. Version `0x01` has no optional field. Version `0x02` adds one, `user_profile_id`, the ID of the user profile under which the accessed or preserved data was created. Because it is optional, a `0x02` leaf has 11 keys without it and 12 with it.

When the key is present, sorting places it after `type` and before `workspace_id`:

```json
"type":"anthropic_access","user_profile_id":"uprof_01H7Z9W1CEpdPaGUP2rbg1XD","workspace_id":"wrkspc_01PaGUP2rbg1XDh7Z9W1CEpd"
```

The assertion should expect exactly 11 keys for `0x01` and either count for `0x02`.